CI/CD pipelines, tests and production deployments benefit from isolation, meaning control over which settings an agent reads from the filesystem. Version 0.1.0 of the Claude Agent SDK for Python provided that control with a list of locations drawn from `["user", "project", "local"]`. The list goes in the `setting_sources` option. On 0.1.60 or later an empty list opts out of filesystem settings. Here only the project location is selected:

```python
from claude_agent_sdk import ClaudeAgentOptions

options = ClaudeAgentOptions(setting_sources=["project"])
```